Getting from one question to one combined answer across several workplace tools takes a fixed sequence in Anthropic's enterprise-search plugin: check available sources, parse the user's query, decompose it into sub-queries, execute the searches in parallel, rank and deduplicate the results, and present unified results. These are steps 1 through 6 of the instructions in the plugin's `search` skill, published in the GitHub repository anthropics/knowledge-work-plugins.